**Q: When I move someone to a new seat tier in Claude for Government, when does it apply? And they start with a clean usage slate, right?**

The new tier takes effect on the user's very next request. If it allows a different set of models, any model outside the new tier's allowed list becomes unavailable to them immediately, so check that list before you move someone who is in the middle of work.

The slate is not clean, however. Moving a user between tiers in Claude for Government does not reset their usage counters. What they have already used carries over and is measured against the new tier's limit on their next request. Clearing usage is a separate action, **Reset usage limits**, which has its own conditions.